An online shop's support bot, running on Claude Opus 5.5 through the Claude API, offers a refund function only after the customer supplies an order number. The developer does this by rebuilding the `tools` array midway through the chat, and the very next request reads nothing from the prompt cache.

The cause is position. Tools render first, ahead of `system` and `messages`, so adding or removing a definition invalidates the tools, system and messages caches together.

Leave the top-level tool definitions untouched and express the change with `tool_addition` and `tool_removal` blocks. These travel in a system message inside `messages[]`, after the cached prefix, so the earlier bytes still match. The refund function arrives through a `tool_addition` block and can later leave through a `tool_removal` block.

The feature is in beta. Send one of two beta headers: `mid-conversation-tool-changes-2026-07-01` or `inline-tools-2026-09-15`.